**Do I have to start a Claude Managed Agents session before I can upload its input data? I'm working in Python.**

No, the upload is a separate call that takes no session ID. Open the file in binary mode (`"rb"`) and pass the file object as `file` to `client.beta.files.upload`, in the beta namespace of the Anthropic Python SDK:

```python
import anthropic

client = anthropic.Anthropic()

with open("survey.csv", "rb") as f:
    file = client.beta.files.upload(file=f)

print(file.id)
```

The object that comes back has an `id`, and `file.id` is how you identify the upload afterward. You use it when you create the session with `client.beta.sessions.create`, by placing it in the `file_id` field of an entry in the `resources` list.